Diego is cleaning up after a hackathon. His script removes leftover test resources by calling the same removal method on each kind, and he can't find that method for the AI workers his team created.

The Anthropic TypeScript SDK lists no `delete` method under the beta namespace `client.beta.agents`. It offers `archive`:

```ts
client.beta.agents.archive(agentID, { ...params });
// POST /v1/agents/{agent_id}/archive -> BetaManagedAgentsAgent
```

The call takes the agent's ID, archives that agent and returns the `BetaManagedAgentsAgent`. Agents differ here from two neighbouring beta resources: `client.beta.environments` and `client.beta.sessions` each have both `delete` and `archive`. Diego's script can therefore keep calling `delete` on environments and sessions, but for agents it needs a separate branch that calls `archive`.